A journalist covering Japanese media exports is writing about where AI translation might go after comics, and needs a company that has stated its intentions.

Anthropic's case study of the manga startup Orange records them. Orange aimed to use AI to break down language barriers in entertainment. It planned to make manga accessible to global readers while ensuring proper compensation for creators, and it also planned to expand its use of Claude beyond manga to anime and other entertainment forms. The journalist should report these as aims and plans at the time of the case study. What the study describes Orange as already doing is using Claude to deliver English-translated digital manga.